Sending a bot token to a user API, or the reverse, is one common way for a Zoom integration to fail authentication. A token that lacks scopes can fail the same way, and so can one that is expired or revoked. According to the error-codes reference of the team-chat skill in the Zoom plugin for Claude (anthropics/knowledge-work-plugins), these three patterns are the usual causes of the error `Invalid access token`.